# How to turn off or reassign quick entry shortcuts in Claude Desktop on Mac

Quick entry lets Claude Desktop users on macOS call up Claude from any application. It is driven by two keyboard shortcuts: the quick access shortcut, which opens a text box for a new message, and the voice shortcut, which starts dictation (macOS 14 or later). Enabling them is not permanent, and you can switch them off whenever you like.

## Find the settings

1. Open Claude Desktop.
2. Go to **Settings > Desktop app**. If your app shows the older Settings layout, look instead in **Settings > System**, under **This computer**.

## Turn shortcuts off

The two shortcuts are controlled separately. You may disable the quick access shortcut alone, the voice shortcut alone, or both together. For example, someone who likes typing quick questions but never speaks to Claude can keep quick access and turn off only voice.

## Reassign instead of disabling

When the real problem is that another app uses the same keys, changing the shortcut keeps the feature available.

- **Quick access shortcut**: the default is a double-tap of Option. Option + Space is the built-in alternative, and you can also create a custom keyboard shortcut that doesn't overlap with your other applications.
- **Voice shortcut**: its dropdown lets you use Caps Lock, set a custom keyboard shortcut, or disable it entirely. It starts out disabled, because using Caps Lock for dictation takes over that key.